**Is `cache_missed_input_tokens` an exact tokenizer count?**

It's an estimate, derived from byte lengths before tokenization. Cache diagnostics on the Claude API attaches this integer to the four `*_changed` miss reasons (`model_changed`, `system_changed`, `tools_changed`, `messages_changed`). It approximates how many input tokens fell after the point where your request diverged from the previous one, which shows how much cacheable prefix was lost.

Use it to judge magnitude, for instance to decide which of several conversations' misses to investigate first. Don't use it as a billing number, and don't expect it to reconcile with `usage.input_tokens`: the two can differ, and the estimate occasionally comes out larger.